# Reply to a colleague: "Does a clean run mean we have seen everything?"

You asked whether a fully passing check of our transparency log (the beta, Merkle-tree record that comes with Access Transparency on Claude Platform) means we know of every access. "Everything" can mean four things here, and the answers differ.

**Every event ever recorded for us?** The log, whose permanent origin string is `axt.anthropic.com/<your organization UUID>`, belongs to our organization alone. It receives the `anthropic_access` and `cmek_preserve` events recorded after its creation, so its coverage begins there.

**Every event in the log?** Inclusion proofs alone will not tell you. Such a proof shows that one event we were served is present at its position under a signed checkpoint. It is silent on whether the Activity Feed listed all the leaves, the log's entries. For the complete committed set, read the entry bundles, which contain every leaf.

**Every field of an event?** Only the leaf fields are covered, and for those the match with what Anthropic committed is byte for byte. `workspace_uuid` is an example of a served field that no leaf version includes, so the proof does not reach it. A field introduced later gains coverage when a leaf version includes it, and not before.

**Every access that took place?** The log cannot prove that. It does not show that all accesses were recorded, nor that a recorded event portrays its access accurately. Its claim is limited to this: whatever was committed has stayed unchanged. Having the log also makes no difference to what Access Transparency covers or to when events reach us.